**How do I print our Claude Enterprise organization's project tag categories from Python?**

Those categories are called tag keys, and the Anthropic Python SDK lists them with `client.beta.organization.apps.project_tag_keys.list()`. Put your Enterprise Admin API key, with the `read:project_tags` scope, in the `ANTHROPIC_API_KEY` environment variable, then run:

```python
import anthropic

client = anthropic.Anthropic()

for tag_key in client.beta.organization.apps.project_tag_keys.list():
    print(f"{tag_key.key}: {tag_key.id}")
```

Each line shows a key's name and ID, for example `cost_code: tkey_011CApj74oBi3YEPAowfXi4W`. Project tags are in beta, so use the latest SDK, which sends the `ce-project-tags-2026-10-09` beta header for you.